**Different usage-report Projects for different folders of one repository**

A Git checkout can report Claude Code usage under a different claude.ai Project per subfolder. Starting in a subfolder gives priority to the Project in its own `.claude/settings.json` over one in the root folder. If it names none, the `.claude/settings.json` files in parent folders up to the checkout root can supply one, except on Linux and macOS when another operating system account owns the repository. This upward search needs Claude Code v2.1.339 or later and, unlike other keys, applies to `attributionProject`:

```json
{
  "attributionProject": "4b1d7e2a-9c3f-4e8a-b6d1-2f5a7c9e0b13"
}
```